Last spring, a sales analyst named Kwame had Claude build a pricing table as an artifact inside a conversation. He still opens it now and then, and he assumes it will survive even after his company's old chats are cleared.

It will not. His employer uses custom data retention controls on a Claude Enterprise plan, and when chats reach the end of their retention period, those chats are deleted along with any artifacts within them. This covers chats inside projects too, though a custom period set for projects supersedes the chat period. The chat period counts from the last message in the conversation. Deletion is permanent, so Kwame's pricing table cannot be recovered once its chat has passed the period.